**Questions and answers: unexpected behavior in corporate-legal setup**

These answers concern the cold-start-interview skill of the corporate-legal plugin in Anthropic's claude-for-legal repository. The config file is `~/.claude/plugins/config/claude-for-legal/corporate-legal/CLAUDE.md`.

*Why did setup not start?* A config file with no placeholders and no pause comment counts as already configured, so Claude is told to skip setup unless `--redo` or `--module [name]` is passed. The interview starts outright when the file is absent.

*Why was I offered a resume?* Two states lead there. The comment `<!-- SETUP PAUSED AT: -->` prompts an offer to pick up from that section. `[PLACEHOLDER]` markers without that comment mean the template was never completed, and the choice is between starting fresh and resuming where the placeholders begin.

*Why was a file copied?* A populated CLAUDE.md, free of `[PLACEHOLDER]` markers, was at the old cache path `~/.claude/plugins/cache/claude-for-legal/corporate-legal/*/CLAUDE.md` while the config path had none. The skill has Claude copy it over and report what was migrated.

*Why does a connector show ⚪ and not ✓?* It is configured but untested, and a one-line how-to for confirming it should accompany the mark. A ✓ requires an MCP tool call that actually succeeded. Entries in `.mcp.json` alone never earn one, since that would mislead users into believing something is wired up.

*Why the warning about project scope?* The working directory is inside a project, so the plugin may be project-scoped and limited to reading files there. Claude is to say this once and ask for confirmation: continue and move files into the folder, or pause and reinstall user-scoped per QUICKSTART.md. No warning appears in the home directory.